**Q: Is it true that Kepler's founders came from Palantir and talked to well over a hundred finance firms before starting the company?**

Yes on both counts. Vinoo Ganesh and John McRaven spent years at Palantir building data systems for defense, energy and financial firms. Before founding Kepler in 2025, they spoke with 147 financial firms, including private equity, hedge funds and investment banks. Anthropic's April 30, 2026 profile reports that they heard the same thing at nearly all of them: everyone wanted to use AI for research, but nobody trusted the output. One managing director asked them, "How am I supposed to trust something I can't audit?" The two went on to build a trust and verification layer for AI in financial services.